**Where the reported latency numbers come from**

The figures reported at the end of a measured latency search on a Claude API workload are taken from a new pass, run after the results were picked. That pass uses the eval tasks that were set aside, if there are any. It carries the current setup as baseline, every chosen result, and at most two ties per result, where a configuration is a combination of model, effort and thinking and a tie is one that ranks level with the result. This stage is called the final re-run.